**Q: What kinds of over-explaining should I expect from Claude Fable 5 out of the box, and do I need a rule for each?**

Left unsteered, and especially at higher effort settings, Claude Fable 5 can elaborate past what the task needs. Typical forms are:

- surveying options that it won't pursue
- explaining root causes at length
- producing heavily structured pull request (PR) descriptions
- writing code comments that narrate what the next line does

You don't need four rules. A short brevity instruction is as effective as listing each pattern. For example, tell Claude Fable 5 to lead with the outcome, put supporting detail afterward, and leave out details that wouldn't change what the reader does next.